**Opening, middle, and close: the shape of one session in a long Claude task**

Consider a single fresh context window somewhere in the middle of a multi-session coding task on one of Claude's latest models. The prompt shapes each of its three phases.

*Opening.* Claude begins with prescribed steps. "Call pwd; you can only read and write files in this directory" fixes the scope of file access. "Review progress.txt, tests.json, and the git logs" recovers the state, where `progress.txt` holds freeform notes, `tests.json` tracks tests, and git gives a log of completed work plus restorable checkpoints. Claude's latest models are especially good at following state from session to session through git. If an earlier session created a setup script such as `init.sh`, it gracefully starts the servers and runs the test suites and linters, which saves repeating that work. One more instruction holds back new features: "Manually run through a fundamental integration test before moving on to implementing new features."

*Middle.* The prompt explicitly asks Claude to keep track of its progress, focus on incremental work, and efficiently complete components before moving on. It also encourages Claude to plan clearly and to spend its entire output context on the task.

*Close.* That encouragement has one condition: Claude should not run out of context with significant uncommitted work. The notes it leaves behind can look like this:

```text
Session 3 progress:
- Fixed authentication token validation
- Updated user model to handle edge cases
- Next: investigate user_management test failures (test #2)
- Note: Do not remove tests as this could lead to missing functionality
```

A session label comes first, followed by finished items, a "Next:" pointer to the failing test, and a "Note:" warning for whichever session reads the file.